Two engineers at a small agency are arguing over lunch. One insists that the helper for writing Anthropic API code started in JetBrains, because that is where he first saw it. His colleague thinks it came from somewhere else.

She is right. The helper is the claude-api skill, which gives Claude the details needed to write good Claude API code. It was first introduced in Claude Code in March. CodeRabbit, JetBrains, Resolve AI, and Warp bundled it afterward, which put the skill into more of the tools developers already use. JetBrains was therefore one of the later homes for the skill, and Claude Code was the first.